The Anthropic SDKs expose the Rate Limits API, part of the Claude Admin API, as two resources: one for the organization's limits and one for workspace limits, nested under workspaces. Python, Rust and Java spell them as follows.

```python
client.organization.rate_limits
client.organization.workspaces.rate_limits
```

```rust
client.organization().rate_limits()
client.organization().workspaces().rate_limits()
```

```java
client.organization().rateLimits()
client.organization().workspaces().rateLimits()
```

Python uses attributes with no parentheses. Rust keeps the snake case name but calls each segment as a method, and Java calls methods named in camel case.